Would a spending limit leave a contract summary ending mid-sentence? A developer of procurement software asks this before adding one, since the agent works in several threads and each produces long written output.

A session budget in Claude Managed Agents (beta) is enforced between model requests and never in the middle of one. Before each model request, the platform checks the session's consumed list cost, the running total priced at public list rates. A request admitted while the total is under the cap runs to completion. Once the total reaches the cap, every thread in the session pauses ahead of its next request.

The budget therefore won't truncate a response that is being generated. The overall job may still be unfinished when the threads pause, and it picks up again when the budget is changed or removed. Those completed requests can push the total slightly past the cap.